To start a server, run tests or use git, Claude Code draws on its execution tools. Looking up an error message or fetching documentation belongs to the web tools, while matching files by pattern or content by regex belongs to search. Creating, reading, editing, renaming and reorganizing files are file operations. With code intelligence, which depends on plugins, these make up the five general categories of Claude Code's built-in tools. Orchestration tools, such as those that spawn subagents for delegated work or ask the user questions, exist alongside them.